**Q: When opening a Zoom WebSocket, the access token goes in an Authorization header, right, same as the OAuth token request?**

Not in the quick start of the `setup-zoom-websockets` skill from the Zoom plugin for Claude. There, the access token is passed in the connection URL as the `access_token` query parameter, next to `subscriptionId`, which identifies your event subscription. The skill's code notes that the WebSocket URL comes from your subscription settings.

```javascript
const WebSocket = require('ws');

const wsUrl = `wss://ws.zoom.us/ws?subscriptionId=${SUBSCRIPTION_ID}&access_token=${accessToken}`;
const ws = new WebSocket(wsUrl);
```

In that example, the `Authorization` header appears only in the earlier step, the POST to `https://zoom.us/oauth/token` that obtains `accessToken`.